Attribution in a Claude Managed Agents memory store (public beta) covers two events. The first is the mutation itself: each snapshot of a stored text file, known as a memory version, names its actor with a `type` of `session_actor`, `api_actor`, or `user_actor`. The second is redaction, the scrubbing of a snapshot's content, after which the version shows when it happened in `redacted_at` and who did it in `redacted_by`. The actor behind the original mutation is found in `created_by`.